`oauth_org_not_allowed` is an error code surfaced by the Claude Agent SDK and by Claude Code's `-p` non-interactive mode. It corresponds to the message "Your organization has disabled Claude subscription access for Claude Code", which means the API isn't accepting subscription logins for your Claude organization. The fixes are to ask your admin to enable Claude Code access or to authenticate with a Console API key.